Users of a genealogy assistant complain that it slows down at odd moments in long sessions. The developer traces the pauses to a router she built: "when was he born?" goes to a small Claude model, while "reconcile these three census records" goes to a larger one, all in the same conversation.

On the Claude API, moving one conversation from one model to another starts the prompt cache over, so the conversation loses its cached prefix at each hand-off. For many pairs of models the switch also drops the thinking that the earlier model produced.

The fix is to hold the model steady for the whole conversation and vary effort, the setting for how many tokens the model spends on thinking, text and tool calls. The per-message form of effort changes the level between user turns and keeps the cached prefix.